**Why Claude Desktop asked for consent after an update**

A financial analyst entered her company's settings URL into Claude Desktop herself when she installed it. After an update the app asked her to accept a Foundry setting, and when she declined, it quit.

This behavior came with Claude Desktop v2.2553.0 (2026-09-17). That release made `inferenceFoundryResource`, the Foundry resource name, require consent (`consentRequired`) when it arrives from a bootstrap URL (the address serving remote configuration) that the user configured. `inferenceFoundryBaseUrl` and the other providers' endpoint settings already worked this way. Declining quits the app. Because the resource name is required, each such Foundry install prompts once after updating, so she needs to accept it to continue.

A bootstrap URL set by device management, or covered by `trustBootstrapDelivery: true`, never prompts. Values delivered by MDM were unchanged. Earlier releases apply a served value without asking, which explains why she had not seen the prompt before.